**Q: When a user says they can't connect, I never know which Zscaler product to look at first. Does the Zscaler plugin for Claude have anything that looks across several of them at once?**

It has a skill for that situation, called `cross-product-troubleshoot-user-connectivity`. The skill troubleshoots user connectivity issues that span four Zscaler products: ZPA (private access), ZIA (internet access), ZDX (digital experience) and ZCC (the client connector). Its investigation runs end-to-end in numbered steps. Step one is ZCC client status and enrollment, and step two is ZDX digital experience scores and metrics. The skill's description in the Claude marketplace is cut off after the second step, so it does not show what follows those two.